**`ENABLE_PROMPT_CACHING_1H` on Microsoft Foundry**

`ENABLE_PROMPT_CACHING_1H`, set to `1`, makes Claude Code on Microsoft Foundry request a 1-hour time to live (TTL) for its prompt cache in place of the 5-minute default. The variable does not turn caching on, since prompt caching is enabled automatically. It has a cost: cache writes with a 1-hour TTL are billed at a higher rate. In Bash or Zsh:

```bash
export ENABLE_PROMPT_CACHING_1H=1
```